**Is Claude Opus 4.6 one of the models where thinking is always on? And what about Haiku?**

Neither carries that label. Adaptive thinking means that the model decides how much to think, guided by the effort parameter. Comparing Claude Opus 4.6 with the current lineup, three models have adaptive thinking marked "always on": Claude Fable 5.2, Claude Opus 5.6, and Claude Sonnet 5.6. Claude Haiku 5.5 is listed as plain adaptive, without the "always on" marking. The legacy Claude Opus 4.6 is listed as adaptive with extended thinking deprecated, where extended thinking is the manual `budget_tokens` mode of earlier models. If you move from Claude Opus 4.6 to Claude Opus 5.6, you go to a model whose adaptive thinking is always on.